**Clues to what your code altered**

More output tokens, or a `prefix_binding_mismatch` entry in a response's `input_transformations` array, can be your starting point when the Claude API returns no error, or an error that doesn't explain itself. A more informative 400 will point at `system`, `tools`, the first differing message or block, content that was added or lost, or an earlier thinking block that is absent or reordered, provided the API can tell. Either way, search the part of the request that precedes the first block named, because that is where the change sits that made the thinking fail the prefix check.